Newest messages first, and only those from one day: the Claude Compliance API can return that view of a Claude Enterprise chat in a single request.

```bash
curl --fail-with-body -sS -G \
  "https://api.anthropic.com/v1/compliance/apps/chats/claude_chat_01H5CWunD7RpVJ5bHa8RCkja/messages" \
  -H "x-api-key: $ANTHROPIC_COMPLIANCE_ACCESS_KEY" \
  -H "anthropic-version: 2026-10-21" \
  --data-urlencode "created_at.gte=2026-04-10T00:00:00Z" \
  --data-urlencode "created_at.lt=2026-04-11T00:00:00Z" \
  --data-urlencode "order=desc"
```

Messages are sorted on `created_at`. The direction comes from `order` (`asc` or `desc`), and the window comes from `created_at.*` or `updated_at.*` bounds using `gt`, `gte`, `lt` or `lte`. All are parameters of Get chat messages.